The `deploy` skill belongs to the Eksplane plugin in the Claude marketplace. Its job is to apply changes to the Eksplane AWS/EKS platform and ship an application release. It previews changes with the deploy scripts, applies those for non-production, and hands production to the operator. It then runs the CodeBuild image build before the release.